**What are the "4Ds" people mention in AI Fluency?**

They are the four core competencies of the AI Fluency Framework, which is taught in the Claude Academy course "AI Fluency: Framework and Foundations". Each name begins with D:

- **Delegation:** deciding which work to do with AI and which to do independently.
- **Description:** communicating effectively with AI.
- **Discernment:** evaluating the outputs and behaviors of AI.
- **Diligence:** ensuring that collaboration with AI is responsible.

The course treats these four as skills that grow through intentional practice, and it presents them as a lasting guide for working with AI systems as those systems evolve.